The invoice-chase skill in Anthropic's Small Business plugin gives all of its overdue-invoice reminders a common body structure. Whether the tone is Gentle, Neutral or Firm, the email includes the invoice number or numbers, the total amount due, the original due date, the days overdue, and a payment link or instructions. The skill's rule on asking the customer to act reads: "One call to action per email. Never two."